C2SP tlog-tiles (https://c2sp.org/tlog-tiles) and C2SP signed note (https://c2sp.org/signed-note) are the two specifications that define the wire formats of the Access Transparency transparency log, a beta feature read through Anthropic's Compliance API. Together they cover the log's tiles, entry bundles and checkpoints. Tiles are static, cacheable pieces of hash and entry data from which a client can compute proofs. A checkpoint is a short signed statement that commits to every entry so far through a Merkle tree hash.